**The `diagnostics` object on a Messages request**

The `diagnostics` object is how a developer opts in to cache diagnostics on the Claude API. Including it on a Messages request turns on the feature, which compares consecutive requests and finds where the prompt prefix diverged so that the cause of a prompt cache miss is visible. Anthropic says to send the object on every turn, and on the first turn to send it with this setting:

```json
"previous_message_id": null
```